Two companies have merged. One side writes and calculates in Google's apps, while the other uses Microsoft's, including its email program. The operations director has to work out whether both groups can have the same AI assistant without forcing either to switch tools.

Anthropic has a product for each suite. Claude for Google Workspace, which is in beta, covers Docs, Sheets and Slides. Claude for Microsoft 365 covers Excel, PowerPoint, Word and Outlook. Teams can use Claude in whichever suite they work in, so the Google group would use the first product and the Microsoft group the second. For staff who move between the two, Anthropic says that the sidebar will feel familiar to organizations that use both suites. The Microsoft list includes Outlook, while the Google list names the three apps for documents, spreadsheets and presentations.